Three to five people make up the unit that a company should invest in speeding up, because a group of that size can now accomplish far more than before. Getting it to run 3 to 5 times faster would be "totally game changing for the org." Both the advice and the quotation belong to DoorDash co-founder Andy Fang, who offered them to Claude Code creator Boris Cherny during their Office Hours discussion of AI at DoorDash.